The `caller` object on a `tool_use` block shows where a tool call came from. In programmatic tool calling on the Claude API, Claude's code in a code execution container (`code_execution_20260120` or later) invokes your tool, and the response contains a block with `id`, `name`, `input` and `caller`:

```json
{
  "type": "tool_use",
  "id": "toolu_abc123",
  "name": "query_database",
  "input": { "sql": "<sql>" },
  "caller": {
    "type": "code_execution_20260120",
    "tool_id": "srvtoolu_xyz789"
  }
}
```

Within `caller`, `type` names the code execution version and `tool_id` identifies the code execution that made the call.